A compaction summary on the Messages API can be written from a prompt larger than the trigger, the token count that starts compaction at a token threshold. Anthropic's October 21, 2026 test on Claude Haiku 5.5 added 10,000 tokens of filler text with each user turn. The summary was written from the triggering request's prompt plus 44 tokens, and together these ran as much as 7,269 tokens past the trigger.